After Accessfy reports an accessibility finding on a page, a developer can have it corrected in the file currently open in the editor. The correction uses the element evidence taken from that page. In the Accessfy Accessibility Checker – WCAG 2.2 plugin, listed in the Claude marketplace, the slash command for this step is:

```
/fix
```